**How long session transcripts stay around**

A session transcript remains stored until you remove it, because a session in the Claude Managed Agents beta is a stateful resource. Deleting sessions you no longer need is therefore a recommended practice. As for eligibility, Managed Agents falls outside zero data retention, abbreviated ZDR, with the sole exception of self-hosted Managed Agents covered by Legacy ZDR.